**Protecting one tool's results from being cleared**

Suppose an agent on the Claude API uses tool result clearing, a beta context editing strategy that removes old tool results, and Claude turns out to be missing information from one particular tool. That tool can be exempted, so its results stay in the conversation for good and go on occupying context space. To do this, add the tool's name to the `exclude_tools` option. C# and Go developers write the option as `ExcludeTools`, while Java and PHP developers write `excludeTools`.